**I set `git.repository_skills` to `false` on our self-hosted Claude Managed Agents server. Agents can no longer pick up skills from repos, right?**

They still can. `git.repository_skills` (`CMA_GIT__REPOSITORY_SKILLS`, default `true`) only decides whether the server tells a session's agent to look for skills in the `.claude/skills` directory of its repositories. With `false`, that prompt to look goes away, but an agent that lists the repository's files can still come across a skill and follow it.

This matters because a skill instructs the agent. Anyone able to commit to `.claude/skills` in a session's repository can therefore direct what the agent does. Review who has commit access to the repositories you attach, since this setting doesn't block those skills.